**We ran a short pilot with one workspace on our Google Cloud Storage bucket, and it's over. Can we remove the bucket's registration from Anthropic ourselves?**

Not once a workspace has used it. In customer-owned storage, part of Enterprise Frontier Safeguards (beta), the registration is an External Storage, Anthropic's record of your bucket, and it can be deleted only if no workspace has ever used it. A pilot counts as use. Detaching the last workspace doesn't reset anything: the status remains `active` or `draining`, and an Admin API delete fails with `error.details.error_code` set to `external_storage_in_use`. Contact your Anthropic account team at that point.